Before Claude Code can hand Workday Extend work to Workday's agent, a developer needs an account on the Workday Developer Platform and three installs. First comes `wdcli`, the Workday Developer CLI, which is downloaded from the Workday Developer Portal and needs a sign-in. Next is the Workday Developer Agent extension for VS Code or Cursor, which also needs a sign-in. The last install happens in Claude Code, and it is the Workday Developer Agent plugin itself.